**My agent sends requests to a weather service that wants a key, and there's no MCP server involved at all. What does Claude Managed Agents offer for that?**

Use a vault credential of type `environment_variable`. A vault is where Claude Managed Agents (in beta, header `managed-agents-2026-04-01`) keeps credentials that Anthropic manages on your behalf, and this credential type is substituted into outbound requests at egress, meaning at the point where the request goes out. Store the weather key as a credential with `POST /v1/vaults/{vault_id}/credentials`, then attach that vault to the session with `vault_ids`. The other two secret kinds a vault stores, OAuth credentials with auto-refresh and static bearer tokens, are the MCP ones.